An agent deep into a long benchmark question stops and asks the user to repeat the question, and the grader gives it zero. The Claude Cookbook, whose Python agentic search harness runs `claude-sonnet-5-5` on the Messages API, traces this frequent outcome to server-side compaction running with its default prompt: the summary that replaced the history recorded the findings and lost the original request. The missing piece is the custom `instructions` value on the `compact_20260112` edit (beta `compact-2026-01-12`).